**Three sources of client identity when a server is added to Claude by URL**

An OAuth authorization server needs to know which client is asking for access. If a customer adds your remote MCP server to Claude by URL, that identity comes from one of three places: a client ID that the customer registered with you and entered in the dialog, Dynamic Client Registration (DCR), or the Anthropic-hosted Client ID Metadata Document (CIMD) for Claude. A server added by URL this way is called a custom connector, and those three options are how Claude identifies itself for one.